Working out how to split a task with AI can move from the end result back to the individual parts. You and Claude first describe the vision and what would count as a good outcome, then list the separate pieces of work that lead there, and then identify the pieces that call for a human's expertise, creativity or judgment. These are the discussion questions that Claude Academy's AI Fluency Framework Foundations course sets for creating a delegation plan.